**Telling unfinished subagent work from finished work**

A subagent that hit its turn limit used to look as though it was done. Claude Code now labels that output as partial and adds a hint that `SendMessage` can be used to continue the subagent. The behavior applies to subagents that stop at their `maxTurns` limit, and it arrived in version 2.1.246.